A catalog manager responsible for thousands of items asks how often an AI would have to think through the whole range, and what happens when the buyers add something new. Puneet Mehta, Founder and CEO of Netomi, gave an example from the company's Agentic Digital Experience (ADX) product, which adapts a brand's site to each customer as they browse. One brand that Netomi works with has about 4,000 products. The reasoning about them happens once, and then again when a new product comes in. Netomi names this approach primed reasoning: much of a brand's complexity is worked through in advance, and the conclusions are kept in a structured graph called the digital world model. Mehta's reason is that much of what a model must understand about a brand does not change from one customer to the next.